**Is the longer cache worth paying for?**

A bioinformatics startup has two agents on Claude Opus 5.6. One launches analysis pipelines that run for twenty minutes. The other runs quick lint checks lasting seconds. The engineer reviewing the bill wonders whether both should use the same prompt cache setting.

The prompt cache has a default duration of 5 minutes and a 1-hour alternative. In Anthropic's testing with Claude Opus 5.6, the 1-hour cache lowered the cost of tasks with long commands by about 20–25 percent. Writing to it is more expensive, though, so the duration should match the workload.

The pipeline agent is the clear candidate for the 1-hour cache, because its commands outlast the default. The measured savings apply to tasks with long commands, and the lint agent's checks do not fit that description.